A paralegal at a small firm is writing a one-page cheat sheet so the partners can manage their client files in Claude without asking him each time. What he needs are the five subcommands of the matter-workspace skill in the employment-legal plugin of Anthropic's claude-for-legal repository. A slug is the short name that identifies a matter.

```
/employment-legal:matter-workspace new <slug>
/employment-legal:matter-workspace list
/employment-legal:matter-workspace switch <slug>
/employment-legal:matter-workspace close <slug>
/employment-legal:matter-workspace none
```

The `new` subcommand creates a matter workspace, runs a short intake and writes `matter.md`. With `list`, a partner sees matters with their status and an active flag. The `switch` subcommand sets the active matter, and `close` archives one. Finally, `none` detaches from any active matter so that work proceeds at practice level only. The skill's argument hint summarizes all five as `<new | list | switch | close | none> [slug]`.